Port 3001 on localhost belongs to the server side of the Claude Agent SDK's Simple Chat App demo (`simple-chatapp` in anthropics/claude-agent-sdk-demos). After `npm run dev`, the service at http://localhost:3001 is the demo's backend, which combines Express with WebSocket. It is one of two parts that the command launches, the other being the Vite + React frontend.